**Project, workspace and location variables, read as a set**

`ANTHROPIC_GOOGLE_CLOUD_PROJECT`, `ANTHROPIC_GOOGLE_CLOUD_WORKSPACE_ID` and `ANTHROPIC_GOOGLE_CLOUD_LOCATION` together configure Claude Models on Google Cloud (Anthropic managed), the Claude API that Anthropic operates and developers reach through a Google Cloud project. They hold the Google Cloud project ID, the workspace ID and the location. The location defaults to `global` and should remain there. From these values the beta SDK clients build the endpoint, so no URL belongs in SDK code.

```bash
export ANTHROPIC_GOOGLE_CLOUD_PROJECT=orders-app
export ANTHROPIC_GOOGLE_CLOUD_WORKSPACE_ID=wrkspc_...
# ANTHROPIC_GOOGLE_CLOUD_LOCATION defaults to global
```